**Questions a training manager asks about Claude Academy data**

*What exactly gets tracked?* Anthropic runs a site of courses on using Claude, called Claude Academy, at academy.claude.com. When one member of your organization has a record in one course, that record is an enrollment. A member with records in three courses has three enrollments.

*Can our own software read those records?* Yes. The Admin API lists your organization's enrollments, which lets your systems display who took which course and who finished it.

*Does every customer get this?* No. Only Claude Enterprise organizations can use the enrollments endpoint, and an Enterprise organization with HIPAA readiness enabled can't use it.

*I only want to look at the numbers. Do I need a developer?* You don't. Claude Academy has **Org reports**, where you can see your organization's report without writing any code.

*When is it worth asking a developer?* Three jobs suit the endpoint. The first is showing completed Claude Academy courses inside your learning management system. The second is matching completed courses against your own list of teams or departments. The third is recognizing members who earn a badge.

*Our developer asked what counts as "completed." Is it the badge?* It isn't. Each enrollment carries a status, and the member completed the course when `status.type` is `completed`. A badge is an unreliable stand-in for two reasons: some courses never award one, and a badge that was awarded can later be deleted or revoked. A report built on badges would leave out people who did finish their course.